**Could I update our Claude IP allowlist from my laptop at home? I only want to add my home address, and enforcement is already on.**

Not through the Admin API. While the allowlist is on, requests to its IP allowlist endpoints (beta), whether they read the list or update it, have to come from an address that is already on the list. Run the change from a listed machine, such as one on your office network. Pay attention to the protocol version too: IPv4 and IPv6 each need their own range. A list holding only `203.0.113.0/24` doesn't cover a request that leaves over IPv6, which needs an entry such as `2001:db8::/48`. If your home connection uses both, add a range for each.